`max_iterations` in Python and TypeScript, `maxIterations` in C# and PHP, `.maxIterations()` in Java, and `MaxIterations` in Go all cap the loop of the Claude SDK tool runner, the beta helper that automates tool calls. Set the cap when you take over message history by editing the runner's messages in the loop body. Pair it with conditional changes: leave state alone on a turn without tool calls so the loop can still exit. A Python runner limited to 10 iterations, where `get_weather` is a tool you defined:

```python
runner = client.beta.messages.tool_runner(
    model="claude-opus-5-6",
    max_tokens=1024,
    max_iterations=10,
    tools=[get_weather],
    messages=[{"role": "user", "content": "What's the weather in San Francisco?"}],
)
```